A lasting reference to an RBAC (role-based access control) Role should be kept by storing the role's `id`, not its name. The reason lies in how names work: a built-in role is labelled with Anthropic's name for the access it grants, and that label is one Anthropic may change. In the Anthropic Terraform provider, this changeable name appears as the `display_name` attribute of the `anthropic_rbac_role` data source, alongside the `id` attribute.